# Troubleshooting: silence or unexpected behavior in a Cowork project's chat

Use this entry if your organization deploys Claude Desktop with its own model provider and has turned on the project coordinator, so that your Cowork project has a chat of its own plus threads where work runs. A missing reply from Claude can have several explanations, and only one calls for a restart.

**I answered a thread's question in the project's chat and Claude said nothing.** Look just below your answer. Claude relays the answer to the thread, and when it has nothing to add, a line there shows which thread is working on it.

**I fixed a typo in an earlier message and got no new reply.** This is expected. When an edit to a message that Claude already answered changes nothing, Claude might not reply again.

**My edit hasn't reached the thread.** If the edited message started a thread that is now resolved, and that thread's work was stopped before it was done, the edit waits. It goes to the thread together with the next message there.

**A draft message was never sent.** If you selected **Not now** on the draft's card, the draft was set aside, and your next message carried an instruction to Claude not to send it unless you ask. Ask for it to be sent when you want that.

**Claude has stopped replying altogether.** Open the project's settings, choose **Advanced**, and choose **Restart** next to **Restart Claude**. Claude starts a new conversation in which it can see the steps already taken, so that it doesn't repeat them.